**Is there a way to configure timeouts and a proxy on anthropic 1.x without importing an HTTP library at all?**

Often there is. The `anthropic` Python SDK 1.x exports four names that are unchanged from 0.x and already based on `httpx2`, the `httpx` fork that the SDK now uses:

- `anthropic.Timeout`
- `anthropic.DefaultHttpxClient`
- `anthropic.DefaultAsyncHttpxClient`
- `anthropic.DefaultAioHttpClient`

```python
from anthropic import Anthropic, DefaultHttpxClient, Timeout

client = Anthropic(
    timeout=Timeout(60.0, connect=5.0),
    http_client=DefaultHttpxClient(proxy="http://proxy.example"),
)
```

Prefer these exports wherever they let a module drop its `httpx` or `httpx2` import completely. If you also build something outside that list, such as an `HTTPTransport` or a `Limits` object, import it from `httpx2`.